**Q: What actually makes up an action in the Email Agent Demo, file-wise?**

In Anthropic's Email Agent Demo, an action is a TypeScript file placed in `agent/custom_scripts/actions/`. The file has two exports. The `config` object defines the template's metadata and its parameter schema, which describes the inputs. The `handler` function executes the operation with the parameters it is given. Inside the handler, the work is done through methods of `ActionContext`, the object that provides capabilities such as the email API, sending emails and calling AI. In outline, the two declarations begin like this:

```typescript
export const config: ActionTemplate = {
```

```typescript
export async function handler(
  params: Record<string, any>,
  context: ActionContext
): Promise<ActionResult> {
```